A developer experimenting with a gardening-advice assistant tried the Dreams research preview in early July 2026. Her team had standardized on Claude Sonnet 5, found it missing from the models that Dreams supported, and wrote a note in the project tracker saying the two could not be combined.

That note is out of date. On July 10, 2026, Dreams on Claude Platform gained support for two more models: Claude Sonnet 5 (`claude-sonnet-5`) and Claude Fable 5. The team can now use its preferred Sonnet model with Dreams, or try Claude Fable 5. Claude Opus 5 joined the supported models later, on August 1, 2026. On both dates Dreams was labeled a research preview, so the team's planning should record that status alongside the model list.